**If I ask for pairing mode in the Claude Code iMessage plugin, Claude will flatly refuse, right?**

Not flatly. The plugin's `/imessage:configure` skill tells Claude to push back when a user asks for the `pairing` policy, which means explaining the consequence: pairing auto-replies a code to every contact who texts the Mac.

There is room to go ahead after that, under two conditions. You have to insist, and you have to confirm that this is a dedicated line with few contacts. Even then, the skill tells Claude to treat the choice as a one-off and not as a recommendation. Its recommended approach remains the `allowlist` policy, where you add each person's phone number or email address yourself.